**Q: I'm the admin rolling out Claude Tag. How much access should Claude get on day one, and how should I expand from there?**

According to Anthropic, the teams that get the most out of Claude Tag grant Claude generous access from the start and pare it back depending on their organization's admin preferences. For the rollout itself, Anthropic's advice has three steps. Begin with a baseline profile in a few channels. Read the audit trail. Then extend access where the work justifies it, one deliberate grant at a time. Anthropic says that agent identity, Claude Tag's channel-based access model, keeps boundaries firm enough that access never travels somewhere it wasn't granted.